The `diagnostics` field on a Claude API response `Message` holds the result of cache diagnostics, a comparison of the request with an earlier one. It takes one of three values: `null`, `{"cache_miss_reason": null}`, or `{"cache_miss_reason": {...}}`. A plain `null` has three possible causes. The request may have omitted the `diagnostics` object, `previous_message_id` may have been `null` because it was the first turn with nothing to compare, or nothing diverged before the last cache breakpoint.